Drafting comes only after three preparatory steps when Claude builds an AI usage policy with Anthropic's claude-for-legal tooling: reading the team's practice profile, interviewing the user about scope, and searching the web for current published model policies and guidance. Once the chosen sections are written, the draft package goes out, and a decision tree of next steps closes the run. This sequence is the workflow laid down by the policy-starter skill of the ai-governance-legal plugin.